At a landscape architecture studio, a freelance drafter's contract ends on Friday, and the studio is also thinking about dropping its Claude Team plan altogether. Priya, an Owner of the organization, assumes that removing the drafter on Monday will leave him a few weeks of use, the way ending the subscription would.

The two actions have different timing. Removing a member from a Claude Team plan ends that member's access immediately. Canceling the subscription, which an Owner or Primary Owner does in Organization settings > Billing, leaves the team's access in place until the end of the current billing cycle. If the drafter needs Claude through Friday, the removal should wait until his work is finished. If the goal is to end his access right away, removing him does that, while canceling the plan would not.